**Why tightening domains doesn't stop Claude's searches in Slack**

An admin can narrow a channel's Domains entries and egress settings, or switch off the search capability in claude.ai admin settings, and Claude in a Slack channel can still look things up online. The claude.ai setting applies to claude.ai chat. The network rules miss it because the lookup happens on Anthropic's servers, reached over the same route as model traffic, so the sandbox gains no additional exit. Claude Tag channel sessions have no toggle for web search.